**Q: I'm new to this. Can Claude work with phases in Zoho Projects through the plugin, and what are the tools called?**

It can. The Zoho Projects plugin for Claude includes five tools for phases, out of 24 MCP tools in all. An MCP tool is a named operation that Claude can call. For retrieving phase information there are getPhases, getProjectPhases and getPhaseDetail. For adding and changing phases there are createPhase and updatePhase. One naming detail is easy to miss: getPhaseDetail ends in the singular "Detail", whereas the comparable tools for other objects use the plural, as in getPortalDetails, getProjectDetails, getTaskListDetails and getTaskDetails. The phase tools come last in the plugin's Claude marketplace listing.